Claude Haiku 4.5 was trained on data up until July 2025. This is its knowledge cutoff, the date up to which its training data extends, and Haiku 4.5 may not be aware of events or information from after it. The cutoff is one month earlier than the August 2025 date of Claude Sonnet 4.6 and Claude Opus 4.6. Claude Haiku 5.5 has a later cutoff of June 2026.